Dozens of unneeded knowledge-base searches and a second order lookup on every refund showed up when Anthropic ran Opus 5 on its customer support benchmark with planted prompt instructions. The searches were traced to the phrase "be maximally thorough", which Anthropic classes as an emphasis booster. The repeated lookup, which wasted tokens, came from "verify twice", a verification ritual. Both are listed as anti-patterns in Anthropic's "Reducing cost and improving performance with Claude Platform".